**Our project has a lot of MCP servers in `.mcp.json`. Can Claude Code approve them all at once instead of prompting me for each?**

Set the Boolean `enableAllProjectMcpServers` to `true`:

```json
{
  "enableAllProjectMcpServers": true
}
```

Claude Code then approves every MCP server defined in project `.mcp.json` files with no prompt. You can get the same result from the approval dialog: choosing to approve all servers makes Claude Code write this key to `.claude/settings.local.json` for you.

Two limits apply. A server named in `disabledMcpjsonServers` is still rejected. Also, if you haven't accepted a folder's trust dialog, Claude Code ignores the key in the shared `.claude/settings.json` and honors it from user settings, managed settings and `--settings`.